# The post-parity burndown in the Claude Code Migration Kit

Anthropic's Claude Code Migration Kit (GitHub repository anthropics/code-migration-kit-with-claude-code) is a starter set of prompts, templates and scripts for large-scale language migrations with Claude Code. One of its prompts, `prompts/06-post-parity.md`, is titled "06 — Post-parity burndown" and deals with the work that a port left undone.

Its premise is stated in one sentence: "The port shipped bug-for-bug; the markers are everything it deferred." The markers are three labels left in the ported code, `BUG(port)`, `TODO(port)` and `PERF(port)`. On this premise, the set of markers is the full inventory of postponed work.

Timing is strict. The burndown begins only once the Step 6 done-gate has been passed, and it never runs alongside it. That gate has two conditions: every parity test passes, and the original test suite has been re-run clean on the original code. Both counts must be documented, and a Step 6 report containing them is the prompt's prerequisite.

Two placeholders are filled in before use. `[target tree]` names the code from which markers are gathered. `[reviewer model]` is taken from the Model plan that was signed off at the feasibility gate.

The first instruction to Claude is to use a workflow. Claude then collects every marker of the three kinds from the target tree by "mechanical grep, not memory". Its report opens with the count for each marker type, presented as a receipt. The receipt has to be the grep output itself, and a total that Claude merely narrates does not qualify.